For the sequence that runs from a company's earnings call and filings, through an update of the financial model, to a drafted note, the Claude marketplace offers a plugin called Earnings Reviewer. "Earnings call and filings to model update to note draft" is how the plugin's own listing describes that sequence. The page, which carries an Add to Claude link, is found at claude.com/marketplace/plugins/earnings-reviewer.